**`initial_events.user_message.content.image.source`**

`initial_events.user_message.content.image.source` tells where the image in an initial user message comes from. It belongs to the `anthropic_beta_deployment` data source of the Anthropic Terraform provider, where `initial_events` lists the events sent to each session immediately after creation. Three kinds exist. `base64` has `data` and `media_type`; `file` has `file_id`, the ID of a previously uploaded file; and `url` has `url`, the URL of the image to fetch.

```text
initial_events.user_message.content.image.source
  base64
    data
    media_type
  file
    file_id
  url
    url
```